Customer-managed encryption keys (CMEK) on Claude Enterprise can leave a gap in search around setup time. Content added on the same day that you add your key might be missing from search results. The gap is possible rather than certain, and it lasts until that content is next updated. The key itself takes effect up to a day after it is added.